Suppose a credential that Claude uses from Slack stores two path prefixes, and a request sends a list containing only one of them. Afterward the credential has just that one, since every list sent overwrites the stored list. The name, hosts, and secret stay as they were if the request leaves them out. This is how updating a Claude Tag Bundle credential works in the Claude Tag API, a beta for Claude Enterprise organizations only. The same operation handles rotating the secret and changing the name, hosts, or paths, and certain changes, like adding a host, also require the secret.